Script execution is the preferred way for Claude to use most utility scripts in an Agent Skill on Claude Platform. A utility script is a pre-made executable file bundled with the Skill's instructions. Running such a script is more reliable and more efficient than reading it, and Claude can run it without loading its contents into context. The preference covers most utility scripts but not every one: a script with complex logic can instead be offered for Claude to read as reference.